Retiring a customer-managed encryption key (CMEK) registration on Claude Platform on AWS works only once no workspace uses the key any longer; before that point the platform rejects the request. What goes away is the entry recording that the AWS KMS key ARN is registered, while the key in AWS KMS remains as it was. The removal is sent as `DELETE /v1/organizations/external_keys/{id}`, and the principal sending it needs the IAM action named `DisableKey`.